**How can my server tell that an incoming webhook call really came from Zoom?**

Recompute the signature and compare it with the one in the request. The build-zoom-team-chat-app skill, in the Zoom plugin of Anthropic's knowledge-work-plugins repository, first joins `v0`, the `x-zm-request-timestamp` header and the JSON-stringified body with colons. It then computes an HMAC-SHA256 hex digest of that string, keyed with the `ZOOM_VERIFICATION_TOKEN` environment variable. The request is accepted only when the `x-zm-signature` header equals `v0=` followed by the digest.

```javascript
function verifyWebhook(req) {
  const message = `v0:${req.headers['x-zm-request-timestamp']}:${JSON.stringify(req.body)}`;
  const hash = crypto.createHmac('sha256', process.env.ZOOM_VERIFICATION_TOKEN)
    .update(message)
    .digest('hex');
  return req.headers['x-zm-signature'] === `v0=${hash}`;
}
```

A `false` return means that the signatures don't match.